An engineering director is splitting next year's AI budget and cannot decide whether to spend it on helpers for office staff or on tools for programmers. L'Oréal does both with Claude. According to its Claude Platform case study, the company uses Claude in two primary ways. The first is within AI assistants that require high-quality reasoning capabilities. The second is across its software development lifecycle, through tools like GitHub Copilot and Claude Code. Reasoning quality mattered to L'Oréal because it needed help with complex analytical and financial tasks involving math, coding and SQL generation. On the developer side, the case study reported that early testing of Claude Code with 30 to 50 developers was showing promising results for engineering productivity.